After Claude Tag (Claude in a team's Slack channels) launches, every member of the paired workspace normally receives a getting-started DM from Claude, without adding to the organization's usage. An Owner who doesn't want those messages sent switches off the launch-step toggle called **Let members know they can now tag Claude**, which starts enabled. Pairing an entire Enterprise Grid removes the feature: no toggle appears at launch, no DMs go out, and the Claude Tag admin page lacks a row for sending them.